An analyst at a sports-statistics firm runs a notebook that asks Claude to describe match data. She logged in with her work account at eight in the morning, left the notebook looping overnight, and learned the next day that her AWS credentials had lapsed.

Her firm reaches Claude in Amazon Bedrock (`bedrock-mantle`) through IAM assumed roles, the authentication path for identity-federated access. Sessions on this path last 12 hours at most. To start a fresh one she repeats the developer's steps:

1. Authenticate through the corporate identity provider.
2. Assume the IAM role that the administrator configured.
3. Sign requests with the temporary credentials that AWS STS issues.

This path fits work done under a person's corporate identity within a session. For long-lived access, the recommended path is a Bedrock service role with AWS-managed keys, which an AWS administrator provisions.